**Shouldn't `stop_reason` be on `message_stop`?**

*The names match, so that's where my handler looks for it. I want to detect `max_tokens` cutoffs in a Claude API stream.*

The similar names are misleading. A Claude API stream delivers `stop_reason` in the `message_delta` event, together with usage. The job of `message_stop` is to signal, once at the end, that the message is complete. Point your handler at `message_delta`.

If you use the Python SDK's `messages.stream()` helper, you can also read the value from the assembled message:

```python
with client.messages.stream(
    model="claude-opus-5-6",
    max_tokens=64000,
    messages=[{"role": "user", "content": "Write a story"}]
) as stream:
    response = stream.get_final_message()

if response.stop_reason == "max_tokens":
    print("Output was truncated")
```